The support team at Camille's company asked her to give Claude in their Slack channel a skill that another department already used. Camille, an Owner of the organization, knew that it was somewhere in the organization's library and wanted to find it while setting up the channel.

Claude Tag, whose admin settings manage Claude's Slack channels and workspaces, gained this in Claude Code 2.1.334 (December 1, 2026). When adding plugins and skills to a Slack channel or workspace in admin settings, Owners and some admins could search the rest of the organization's library there.

Camille opens Claude Tag admin settings, starts adding plugins and skills to the support channel, and searches the library for the skill. The search was given to Owners and only some admins, so a fellow admin might not have it.